Why can a prompt to Claude contain protected health information (PHI) while a tool's `input_schema` cannot? The two are stored differently. Prompts and responses are protected under HIPAA safeguards, whereas compiled schemas go into a cache kept apart from message content, without equal PHI protections. This caching happens with strict tool use, which a Claude API tool definition enables through `strict: true`.